**Q: Someone told me LG CNS converted every single API with Claude Code, then did the frontend afterwards. True?**

Not on either point. In its Claude Code migration of a Korean construction company's 20-year-old project management system, LG CNS converted 2,888 of 2,913 APIs, which is a 99.1% API mapping completion rate, just short of all of them.

The frontend was not a later phase. Backend and frontend conversion ran simultaneously on 24/7 parallel tracks. On the frontend track, 1,340 screens moved to React from MiPlatform, a proprietary legacy frontend platform, and those screens spanned a main portal and a partner portal. These figures come from Anthropic's customer case study on LG CNS.